**Editing a live tunnel's configuration with few interrupted calls**

An operator has a Claude Enterprise MCP tunnel serving calls and needs to get a new setting into it. The edit might sit in `values.yaml`, in an Argo CD Application or in a Docker Compose `config/` directory. Rolling that edit out to the running tunnel stack, while cutting as few calls as possible, is called applying a change. The operator follows the steps for the tool that manages the install: Helm, Argo CD, `kubectl apply` or Kustomize, or Docker Compose.